Someone trimming a Claude API bill might try removing the reasoning summary from responses, expecting to pay for fewer tokens. Nothing is saved that way. Thinking, Claude's work on a problem ahead of the answer, is billed in full as output tokens, seen or unseen. The reverse also holds: asking for the summary adds no charge. So the choice to set `display` to `"summarized"` in the `thinking` object depends on what the app needs to show, and price does not enter into it.